A Claude API application that both defines tools inside messages and adds or removes tools by reference needs only one beta header for the two jobs. Sending `mid-conversation-tool-changes-2026-07-01` alongside it is unnecessary. The choice of header does not alter where a tool change may be placed: in either case, for example, it cannot come directly after a paused assistant turn. The header that covers by-value and by-reference changes together is `inline-tools-2026-09-15`.